# Reading the output of `cma-server-admin bootstrap`

A self-hosted Claude Managed Agents server ships with an admin CLI named `cma-server-admin`. A worker is a process that runs an agent's built-in tools, such as `bash`, for the sessions in one environment. When you run workers yourself, the CLI's `bootstrap` subcommand creates their environment and its key. The Claude Console isn't used for this step. The CLI is at the top of the release archive, so change to that location first.

```bash
echo "$ANTHROPIC_API_KEY" | ./cma-server-admin bootstrap \
  -base-url http://127.0.0.1:8400 -name my-env -key-file -
```

**What goes in.** The pipe supplies the server API key, which `-key-file -` accepts. `-name` names the environment. `-base-url` is the address that workers use to reach the server. `http://127.0.0.1:8400` suits workers on the quickstart stack's own machine, while workers elsewhere need the `https` address of the TLS proxy in front of the server. The CLI calls that same address, so it must be reachable from wherever you type the command.

**What comes out.** Among the printed lines are these:

```text
export ANTHROPIC_BASE_URL='http://127.0.0.1:8400'
export ANTHROPIC_ENVIRONMENT_ID='env_...'
export ANTHROPIC_ENVIRONMENT_KEY='sk-ant-oat01-...'
# key id: 'etok_...'  expires: '...'
```

The three `export` lines are the worker's settings. The server API key isn't among them, and it should stay off the machines that run workers. Those workers belong in a container or VM with nothing inside that you need to protect.

**What to save.** The `sk-ant-oat01-...` value appears this one time only. Copy it into your secret manager together with the `etok_...` ID and the expiry. The key is good for 365 days and then stops working, so replace it before that date.